Deleting your working folder after a successful apply discards the Terraform state for an Enterprise Frontier Safeguards (beta) customer-owned storage bucket on Amazon S3. The following apply then fails when it reaches the bucket, and the two ways to recover are restoring the state or running `terraform import` for the resources. Preserve the whole folder instead, with `terraform.tfstate`, `.terraform/`, and `.terraform.lock.hcl` in it. The state lives there because the setup file from the Claude Console has no backend block.